Marketing analytics that spans many channels, drawing on 600+ connectors, is what one plugin in the Claude marketplace on claude.com offers. That plugin is Funnel. The connectors reach advertising, analytics and other platforms, among them LinkedIn Ads, Google Analytics and Shopify, so that a user can put questions about marketing performance across those channels to Claude.